**Q: Need a curl example for approving a Claude Enterprise spend limit request. No email to the employee, please.**

This call to the Claude Enterprise Admin API (public beta, for Enterprise plans with usage credits enabled) approves the request and skips the notification:

```bash
curl -X POST "https://api.anthropic.com/v1/organizations/spend_limit_increase_requests/slir_01AbCdEfGhIjKlMnOpQrSt/approve" \
-H "x-api-key: $ANTHROPIC_ADMIN_KEY" \
-H "content-type: application/json" \
-d '{"amount": "75000", "suppress_notification": true}'
```

Replace the `slir_` ID with the pending request you want to resolve. The `amount` is the member's new per-user limit for the period, sent as a string in minor units of the currency, so `"75000"` in USD means $750. With `suppress_notification` set to `true`, Anthropic doesn't email the member about the approval; the default is `false`. The key in `$ANTHROPIC_ADMIN_KEY` needs the `write:spend_limits` scope.